**Skills are off for me in Claude. How do I repeat my close request?**

*Everyone says to save my variance commentary request as a skill, but skills are turned off on my Claude account. Is there a workaround, or do I start from scratch every month?*

There's a simple fallback. A skill is a saved procedure that Claude follows for one task, such as drafting commentary for whichever cost center you name. Without skills, keep the first message you sent, the one that produced the commentary you liked, and reuse it. Send it again in a new chat in your project, with the month and cost center changed to the ones you need.